# Troubleshooting: an MCPB does not reach the intended audience

**Symptom.** You packaged an MCP server as an MCP Bundle (MCPB, a `.mcpb` file), and it works in Claude Desktop. You now want people to use it in Claude on web and mobile, you want to push updates to everyone centrally, or you want it listed in the directory.

**Cause.** These goals belong to a different kind of integration. The server in an MCPB runs on each user's machine and talks over stdio (standard input and output). That placement is how it reaches local files, locally installed tools, and systems behind the user's firewall without cloud infrastructure. A remote connector is arranged differently: it runs on your servers, uses HTTPS, and is accessed through Anthropic's infrastructure.

**Diagnosis.** A remote connector is the better fit when you need any of the following:

* Distribution across Claude on web, mobile, and desktop
* Centralized updates pushed to all users
* A public-facing integration that multiple organizations use
* OAuth flows in which tokens are managed on the server side
* Cloud services and public APIs with centralized infrastructure

**Fix.** For reach or a directory listing, build a remote MCP server, which reaches people on every surface. When the server has to stay local and you still want a directory listing, include it in a plugin instead of submitting the bundle.

**When to change nothing.** An MCPB remains appropriate for internal use or private distribution to people who work in Claude Desktop and need local or internal resources.